Switching a client from the `managed-agents-2026-04-01` beta header to `agent-memory-2026-07-22` does not alter how memories are listed from a Claude Managed Agents memory store, the beta resource for cross-session memory. The ordering remains stable and server-defined, while `path_prefix` and `depth` work just as they did. The endpoint that behaves this way under either header is `GET /v1/memory_stores/{memory_store_id}/memories`.